**Q: On call this week. `CMAScheduledRunsMissed` just fired and I've never seen it. What is it, and how do I find the culprit?**

It is a Prometheus rule for self-hosted Claude Managed Agents that fires when a scheduled run starts no session. The rule ships in `monitoring/prometheus-alerts.yaml` in the release's archive. Setting it up means first sending the server's metrics to Prometheus and then loading the rule.

To identify the scheduled deployment involved, look for this field in the server's log:

```
deployment_id
```

To find runs that were skipped, search the same log for this text:

```
skipped a deployment's scheduled runs
```